At month end, an accountant named Samuel collects Zoom invoices for each branch of a dental group and files them. He asks the group's developer which permission would let a job fetch the paperwork automatically.

The developer points to `billing:master`, a classic Zoom OAuth scope, meaning a named permission that an app requests. The Zoom plugin's classic scopes reference in Anthropic's knowledge-work-plugins repository associates it with "List billing invoices", "Get invoice details", "Download an invoice file" and "Download an invoice file (v2)". For reports across sub accounts, the scope lists APIs to generate, list, download and delete billing invoice reports. It also lists "Get billing information", "Update billing information" and "List upcoming renewal accounts". Samuel should know that the scope is described as "View and manage sub account's billing info" and includes update and delete APIs as well as downloads.